The internal-investigation skill in Anthropic's employment-legal plugin, part of the claude-for-legal repository, has two intake flags: Weingarten, for union or collective bargaining coverage, and Garrity, for public employers. If either fires, Claude is told to research the applicable rules, cite primary sources and verify currency. For Weingarten that means the NLRA and state public-sector labor statutes; for Garrity, the 5th Amendment, the Garrity line of cases and any state analogs. The skill adds: "Do not interview until the protocol is adjusted."